The term idle cleanup refers to a housekeeping step in self-hosted Claude Managed Agents: after a session has sat idle for a set time, its `/workspace` files are deleted. Two situations make it risky during a rollback to an earlier release. On release 0.17.x or earlier, idle cleanup can remove files that are still needed. The same can happen after any restore of a database backup, whichever release is running at that point.